Kwame runs four terminal tabs on one workstation, each with Claude Code working on a different microservice. Worried that the tabs would fight over his sign-in when it came up for renewal, he had started closing all but one before taking a break.

Claude Code handles this case itself. Parallel sessions on one machine share a saved login, and they coordinate its renewal so that only one process refreshes the token at a time.

The sharing described here applies to sessions on the same machine. One version detail matters as well: before v2.1.211, waking the machine from sleep could make two sessions renew with the same token, which revoked the saved login. Kwame can see his version with `claude --version`.